A session run continues past the webhook delivery timeout, so a Go service for self-hosted Claude Managed Agents acknowledges the delivery and moves the work into a goroutine off `context.Background()`. With no `RunOne` shortcut in the Go SDK, that goroutine combines two pieces. It steps through claimed items with `poller.Next()`, and for each one it fills `environments.HandleItemOptions` with `WorkID: item.ID`, `EnvironmentID: item.EnvironmentID`, `SessionID: item.Data.ID`, the `EnvironmentKey`, and `WorkSecret: item.Secret`. Those options go, after `ctx`, to `worker.HandleItem`. Without `WorkSecret`, sessions that use memory stores fail at claim time.